The team behind a customer support widget parses Claude's Messages API stream by hand. To notice declined answers, they search the visible text for apologetic phrases, which misses most cases. The stream already carries a precise signal. When a safety classifier stops a streamed response, the stream ends with `stop_reason` set to `"refusal"`.

The place to look is the `message_delta` event. It holds the stop reason together with `stop_details`, an object with a `category` and an `explanation` for the refusal. After that, a `message_stop` event ends the stream. The widget's parser should therefore read `stop_reason` from `message_delta`, keep `stop_details` when the reason is `"refusal"`, and finish up on `message_stop`. The phrase matching can be deleted, since the check now rests on a field value.